Victor is outside counsel to several startups. He reviews launches for one client in the morning and another in the afternoon, and he doesn't want details from the first engagement showing up in work for the second.

The Product Counsel Plugin in Anthropic's claude-for-legal repository handles this with matter workspaces. A workspace isolates each client or matter so that context does not leak across them. One command manages them:

```
/product-legal:matter-workspace
```

Its options are new, list, switch, close and none. Victor can create a workspace for each client, list the ones he has, switch when he moves to the afternoon's work, and close a workspace when the matter ends.

The command is for multi-client private practice only. It fits Victor's firm, and it is not intended for an in-house lawyer at one of his client companies.